**I always understood `offline_access` to be OIDC-only. Our auth server for MCP is plain OAuth 2.1, so it's off the table for us, right?**

No, it is available to you. The scope did start out in OpenID Connect (OIDC), but Model Context Protocol proposal SEP-2207, created on 2026-02-04, says that any OAuth 2.1 Authorization Server can adopt it. A server does not have to be fully OIDC-compliant to follow the convention. Adopting `offline_access` gives clients a way to ask for a refresh token explicitly. SEP-2207 is a Final proposal preserved as a record of the accepted design, so confirm requirements against the current MCP specification.